# Reference card: message thread helper spellings in seven SDKs

The message thread helper wraps a beta Messages API feature that stores a conversation on the server for a short time. It adds the `message-threads-2026-08-12` header, creates the thread on the first turn and sends only new messages afterward. Behavior is identical across the languages below, while the names follow each SDK's style.

| SDK (minimum release) | Create the helper | Send a turn |
| --- | --- | --- |
| Python (2.2.0) | `client.beta.messages.thread(...)` | `thread.send({...})` |
| TypeScript (1.2.0) | `client.beta.messages.thread({...})` | `await thread.send({...})` |
| Go (v2.2.0) | `client.Beta.Messages.NewThread(anthropic.BetaMessageThreadCreateParams{...})` | `thread.Send(ctx, anthropic.BetaMessageThreadSendParams{...})` |
| Java (3.2.0) | `client.beta().messages().thread(ThreadCreateParams.builder()...build())` | `thread.send("...")` |
| C# (13.2.0) | `client.Beta.Messages.Thread(new ThreadCreateParams { ..., Messages = [] })` | `await thread.Send(...)` |
| PHP (1.2.0) | `$client->beta->messages->thread(...)` | `$thread->send([...])` |
| Ruby (2.2.0) | `client.beta.messages.thread(...)` | `thread.send_message({...})` |

Three rows deserve a second look. Ruby is the only language in which the turn method is called `send_message`. Go is the only one whose creation method is named `NewThread`. In C#, `Thread` is an extension method that lives in `Anthropic.Helpers.Beta`, and `Messages` is a required member of `ThreadCreateParams`, which explains the empty `Messages = []` when a conversation has no opening messages.

Rust has no row because its SDK offers the `thread` request parameter but no helper.

Sending is only part of the helper's surface. It also has `append`, `update`, `fork` and `params`. A turn can be streamed, structured output is supported, and a tool runner can run on the thread.